# Four wrong guesses about agent, session and environment permissions

Developers often infer a permission from a route's name. On Claude Models on Google Cloud (Anthropic managed), where Google Cloud IAM requires one permission per route and returns HTTP 403 without it, these four guesses turn out to be wrong.

**"There must be an `agents.delete`."** Agents have five permissions: `agents.create`, `agents.get`, `agents.list`, `agents.update` and `agents.archive`. You can archive an agent with `POST /v1/agents/{agent_id}/archive`, but you cannot delete it. The guess is understandable, since sessions, environments and vaults each come with both `archive` and `delete`.

**"Removing a resource from a session needs `sessions.delete`."** That permission covers `DELETE /v1/sessions/{session_id}` alone. `DELETE /v1/sessions/{session_id}/resources/{resource_id}` is authorized by `sessions.update`, and so are adding a resource (`POST /v1/sessions/{session_id}/resources`) and changing one (`POST /v1/sessions/{session_id}/resources/{resource_id}`). `sessions.create` plays no part in adding a resource, as it covers only `POST /v1/sessions`.

**"By the same logic, updating a work item needs `environments.update`."** The session pattern doesn't carry over here. `environments.update` authorizes only `POST /v1/environments/{environment_id}`. A work item in the environment's queue is updated with `POST /v1/environments/{environment_id}/work/{work_id}`, and that route falls under the separate `environments.processWork` permission.

**"`environments.processWork` is all that a worker uses."** A self-hosted sandbox worker, which picks up work items and runs sessions, touches other resources too. Among other permissions, it uses `sessions.get` to read the session and its events, `sessions.update` to send tool results, and `skills.get` to download the agent's skills.